**Why a member can't add a custom connector in Claude**

A regular member of a Claude Team or Enterprise organization who wants to connect a remote Model Context Protocol (MCP) server by URL can't add it alone and has to ask an Owner. Once it's been added for the organization, the member connects using their own account. The permission to add such a custom connector belongs to Owners and, on Enterprise plans only, to members with a custom role that includes managing the organization's libraries.